PR Steward, Claude's agent for GitHub pull requests, responds to a stop command such as `@claude stop` by removing its labels and confirming in a comment. It then stays stopped on that pull request, even when you push or comment later. Restarting it takes a deliberate step: comment `@claude steward`, or add the `claude-pr-steward-watching` label again.